# Briefing: four notes that close the audit-xls skill

**Subject.** The audit-xls skill in Anthropic's anthropics/financial-services repository (earnings-reviewer agent plugin) guides Claude through auditing spreadsheets and financial models. It ends with four notes on priorities, frequent errors and limits.

**Balance sheet first.** The balance sheet (BS) balances when Total Assets = Total Liabilities + Equity, which the skill tests in every period. This check comes ahead of the rest, and the skill gives its reason in these words: "if it doesn't balance, everything downstream is suspect." When there is a gap, Claude is told to quantify it per period and trace where it breaks.

**Hardcoded overrides.** The skill calls these "the #1 source of silent bugs" and instructs Claude to "search aggressively." Related items in its formula-level checks include pasted-over formulas, where a cell looks like a formula but holds a hardcoded value, and hidden rows or tabs, which could contain overrides or stale calculations.

**Sign conventions.** Errors over positive and negative signs are, according to the skill, extremely common. Its example is whether cash outflows are entered as positive or negative numbers. Among its listed bugs for 3-statement models is working capital changes carrying the wrong sign.

**VBA macros.** Some models compute values through macros. Where a model uses VBA macros, the skill has Claude flag any macro-driven calculations that reading the formulas alone cannot audit.